A high school robotics teacher comes home with a small pocket-computer kit from a maker program and wants help getting it running without piecing the setup together herself. She already uses Claude Code for lesson materials.

The tool for her is the cwc-makers plugin. It provides onboarding for the Code-with-Claude Makers Cardputer kit, described at claude.com/cwc-makers, and the hardware it works with is the M5Stack Cardputer-Adv. The plugin is one of Anthropic's own: it lives in the `/plugins` folder of the `anthropics/claude-plugins-official` repository, the folder for plugins that Anthropic develops and maintains, and it is offered through the `claude-plugins-official` marketplace for Claude Code.

She installs it with `/plugin install cwc-makers@claude-plugins-official`, connects the Cardputer-Adv over USB-C, and types `/maker-setup` to begin onboarding.